**Holding a personal and an Enterprise Claude account during a domain claim**

Some people already belong to their company's Claude Enterprise organization and also have a personal Claude account (Free, Pro, Max, or Ultra) on the same work email domain. Once the admin claims that domain, the personal account can't coexist with the Enterprise workspace and will close. Already having the Enterprise account doesn't rule out moving personal data: these users can choose "Bring what you can," provided they have a seat and the organization hasn't turned on HIPAA readiness or customer-managed encryption keys (CMEK).